By default, a Claude Team or Enterprise organization has no list restricting the Git repositories that people add as plugin marketplaces in claude.ai. An Owner who wants Claude to turn away unapproved repositories can change that, with some exceptions. Marketplaces already in place stay when the rules are set or changed, uploaded plugins go unchecked, and so do the Anthropic-built marketplaces listed under **Browse Anthropic sources**. The tools for this are an allowlist, a blocklist, or the two together, and appearing on both means the repository gets refused.